The metric called cost per completed task counts what a project pays the Claude API to get one job finished, across every turn that the job takes. It replaces cost per token as the target of optimization. The two can disagree: a Claude model with a higher sticker price may need fewer turns to finish, and it can then be the cheaper option overall. That outcome is possible rather than certain, so cost and quality are read together for each decision.